# Questions and answers: user control over connectors in the Claude apps

Anthropic expanded Claude's connectors to everyday-life apps on April 23, 2026. A connector is an integration with an outside service. The answers below give Anthropic's statements from that announcement.

**What is a connector suggestion based on?**
Claude works from what the user has told it, namely their preferences, their context and the conversation. On that basis it proposes the right app for the task, whether that is finding a reservation, adding to a grocery cart or identifying a flight. This was a change to how connectors show up in conversations.

**Can a company pay to appear in a suggestion?**
No. In Anthropic's words, "Claude is ad-free and will stay that way." Conversations with Claude contain no paid placements or sponsored answers.

**What access does connecting grant?**
Claude gains access to the service on the user's behalf.

**Is data from the connected app used for training?**
According to Anthropic, data from that app isn't used to train its models.

**Does the app see the user's other chats?**
Anthropic says a connected app doesn't see the user's other conversations with Claude.

**Is the connection permanent?**
It is not. The user can disconnect the service at any time.

**Will Claude book or buy things without asking?**
Anthropic says that Claude suggests connectors and makes recommendations while the user stays in control of its actions. Before booking or purchasing something on someone's behalf, Claude is "designed to check with you first."